Two blanks appear in a trial coordinator's screening results. Did the doctor never write about those items, or was the text there but blacked out? The answer changes what he does next.

The review table of the clinical-note-extract skill, in the healthcare plugin of Anthropic's anthropics/healthcare repository, gives every null value a status stating its reason: `not mentioned`, `unclear` or `redacted`. Absent values in this skill are explicit nulls with a reason, never guesses. The skill's sample table shows two of the cases:

| variable | value | assertion | span | status |
|---|---|---|---|---|
| dlco_percent_predicted | *(null)* | — | — | not mentioned |
| smoking_status | *(null)* | — | "tob: [REDACTED]" | redacted |

The span column holds verbatim note text. In this sample, the redacted field still shows the span containing the redaction marker, while the not-mentioned field has no span.